An endpoint engineer at a hospitality group pushed Claude Desktop settings to Windows PCs, and his management console reports success. In Registry Editor he finds the values, one folder level below the Claude policy key. The app still starts as if nothing was configured.

The extra level is the cause. Claude Desktop reads Windows policy values only when they sit directly under one of these two keys:

```
HKLM\SOFTWARE\Policies\Claude
HKCU\SOFTWARE\Policies\Claude
```

The app never reads values nested in a subkey, and that is how some ADMX-based and Policy CSP tooling writes them. He changes the deployment so that each value is written at the top level of `HKLM\SOFTWARE\Policies\Claude`, the preferred machine location, and then confirms in Registry Editor on a test PC that the values appear directly under `Claude`.